**Q: I'm new to this. Who are the tear sheets from the S&P Global plugin written for?**

A tear sheet here is a one-to-two page company profile produced as a Word document. The tear-sheet skill in the S&P Global plugin (GitHub repository anthropics/financial-services) tailors it to one of four audiences.

Equity Research serves buy-side and sell-side analysts who are evaluating an investment. IB / M&A is for bankers profiling a company in a transaction context. Corp Dev, meaning corporate development, fits internal strategic teams evaluating an acquisition target. Sales / BD, or business development, is meant for commercial teams preparing for a client meeting. When a request names none of the four, the skill instructs Claude to ask which one applies.